Discovery mode, written `"jwks": { "type": "discovery" }`, tells Anthropic how to find Okta's keys for Claude API Workload Identity Federation. Anthropic reads Okta's `.well-known/openid-configuration` discovery document, takes the `jwks_uri` advertised in it, and fetches the JWKS (JSON Web Key Set) from that address. A federation issuer for an Okta custom authorization server looks like this:

```json
{
  "name": "okta-prod",
  "issuer_url": "https://acme.okta.com/oauth2/aus1a2b3c4d5e6f7g8h9",
  "jwks": { "type": "discovery" }
}
```